**Outreach as a Claude plugin: an overview**

Outreach appears among the plugins in the Claude marketplace on claude.com, under the tagline "Unleash your team's best performance with Outreach AI". The marketplace entry describes the product, says what the plugin is for, and names the tools that it supplies.

On the product itself, the listing calls Outreach an end-to-end AI Revenue Platform for all go-to-market teams. It goes on to claim three results from embedding agentic AI across every revenue workflow: sales productivity increases, pipeline is boosted, and leaders get the visibility and predictability that they need to grow revenue at scale. These are the listing's own claims about Outreach.

On the plugin's purpose, the listing says that it brings Outreach knowledge and actions into Claude. The stated aim has three parts. Teams are meant to move faster, to combine insights across systems, and to complete advanced revenue tasks without switching tools.

The most concrete part of the entry is its tool list, which has 15 items. Each one fetches or searches Outreach data, and together they reach seven kinds of data:

1. Kaia meetings
2. Emails
3. Sequences
4. Prospects
5. Accounts
6. Opportunities
7. Users

The description speaks of both knowledge and actions, while the 15 named tools are all for retrieval, with names built on "fetch", "get" or "search".